**How to create a coding agent without web fetch (Python SDK, Claude Managed Agents beta)**

This procedure builds an agent that has the built-in tools of Claude Managed Agents except for `web_fetch`, the tool that retrieves content from a URL.

1. Add the toolset. Put an entry of type `agent_toolset_20260401` in the `tools` list. This alone turns on every built-in tool, because each is enabled by default when the toolset is included.

2. Add a `configs` array to that entry. It is the place to disable individual tools or override their settings. In the C# and Go SDKs the field is spelled `Configs`.

3. Identify the tool. Each element of `configs` points at one tool through `name`, whose value is a tool name such as `bash` or `web_fetch`. An element may also carry a `type` field holding the same value, but that field is optional.

4. Switch the tool off by setting `enabled` to false.

```python
agent = client.beta.agents.create(
    name="Coding Assistant",
    model="claude-opus-5-6",
    tools=[
        {
            "type": "agent_toolset_20260401",
            "configs": [
                {"name": "web_fetch", "enabled": False},
            ],
        },
    ],
)
```

The resulting agent, running on `claude-opus-5-6`, keeps the other seven built-in tools, including `web_search`. To remove both web tools, give each its own entry. In JSON the toolset entry becomes:

```json
{
  "type": "agent_toolset_20260401",
  "configs": [
    { "name": "web_fetch", "enabled": false },
    { "name": "web_search", "enabled": false }
  ]
}
```